`scopes` is a space-separated string in `inferenceIdpOidc`, the OpenID Connect identity provider object of Claude Desktop on 3P (since version 2.7032.0). When it is unset, the browser sign-in requests `openid profile email offline_access`. Setting it calls for care in ID-token mode, where `bearerTokenType` is `id_token`, the default. In that mode the app does not add `offline_access` to scopes that the administrator sets. The administrator includes `offline_access` by hand; otherwise users sign in again each time the token expires.